**Buttons under Claude's questions in Slack**

*Q: Claude asked me something in Slack today and there were buttons underneath, which I hadn't seen before. None of them matched what I wanted. What am I supposed to do then, and will every question look like this?*

A: Choose Other. In the Claude Code 2.1.359 release (January 5, 2027), Claude Tag added answer buttons to some of Claude's questions in Slack. You can pick one of the offered answers, or choose Other, after which Claude asks what you'd like instead. As for your second question, no: the buttons were added to some of Claude's questions, so you may still see questions in Slack that come without them.